`abc123.tunnel.anthropic.com` is an example of a tunnel domain, the address assigned to one Claude Enterprise MCP tunnel. Such a tunnel exposes a private Model Context Protocol (MCP) server to claude.ai as a custom connector. Claude is the only sender that can make requests to the domain. Neither a web browser nor `curl` counts as a test of it, so confirm that the tunnel works by making the request from Claude.